Bid day is close for an estimator at a flooring subcontractor in Texas. The apartment project on her desk calls for many different tiles and vinyl floors, laid out room by room in the architect's documents, and pricing them one product at a time would take hours she needs elsewhere.

The Flume plugin for Claude is not limited to single products. It can price whole spec lists, finish schedules and bid packages. She can therefore bring the project's finish schedule, the document listing the finishes for each room, or the full bid package, and ask for it to be priced as a whole. The materials Flume covers are ceramic and porcelain floor and wall tile and vinyl flooring, for projects in the US, which matches the tile and vinyl lines in her package.